A desktop app with no server of its own registers as a public client for signing in with Claude, a beta feature, and that type leaves one option out of reach. The option is reserved for apps whose back end proves the app's identity by sending a client assertion (`private_key_jwt`) or a client secret. Those apps are confidential clients, and they alone can add Linked billing.